A hiking club's organizer uses Claude on a Pro plan with an online trail service. Some of its tools, such as searching public trails, need no account, while saving routes does. She wants the public search to be usable without logging in first.

The trail service runs a remote MCP (Model Context Protocol) server, which she adds to Claude as a custom connector with "OAuth" as the sign-in method. The setting that fits is "Sign in when needed," which lets tools that don't need an account work right away. To turn it on while adding the connector, she opens the three-dot menu under Other options and switches on "Sign in when needed." The setting appears among the OAuth steps on Pro and Max plans, and when a connector is added for a Team or Enterprise organization.